**I'm recording a Claude Code tutorial, and the startup screen shows my folder path with my computer username in it. Any way to keep that off camera?**

Set the environment variable `CLAUDE_CODE_HIDE_CWD` to `1` before launching. Claude Code then leaves the working directory out of its startup logo, which is handy for recordings and screenshares where the path would reveal your OS username. On macOS, Linux or WSL:

```bash
export CLAUDE_CODE_HIDE_CWD=1
claude
```

In Windows PowerShell, the equivalent first line is `$env:CLAUDE_CODE_HIDE_CWD = "1"`. A variable set in the shell this way lasts only for that terminal session, so you can use it for the recording alone.